**If I use our organization's Claude account, is what I type completely private? And does it train the model?**

On training: under Anthropic's commercial terms, conversations and files in a Claude Team or Enterprise account are not used to train AI models by default. Colleagues also can't see them unless you share them.

"Completely private" overstates it, though. Your organization's Primary Owner, the single top-level role on the account, can export all conversations. On Enterprise, compliance tools can also reach them through the Compliance API. Anthropic itself may process conversations for internal processes such as safety-related review, product support or incident response, which its Data Processing Addendum describes. If your organization's agreement with Anthropic says something different, that agreement governs.